Kenji's labmate shared a Claude Science chat with a clustering analysis. Kenji wants to try a different cutoff and ask about an odd point in one plot. His plan was to request the files and redo everything from scratch.

On Team and Enterprise plans without HIPAA compliance enabled, he can build directly on a chat that someone in his organization shared. He opens it on a computer and starts his own chat in one of two ways. To continue the analysis, he selects **Continue in your own chat** at the bottom and tells Claude what to do next, such as the new cutoff. To ask about one result, he opens the figure or table, clicks the part in question, and sends a comment. That comment goes to Claude in his new chat.